**Reference card: typing, speaking and leaving in Claude Code agent view**

Agent view is Claude Code's screen for background sessions, opened with `claude agents`. It is a research preview, so its keyboard shortcuts may change. There are three places to interact with sessions: the dispatch input at the bottom, the peek panel's reply input, and the full conversation you attach to.

**Dispatch input** (describes a new task)

- `/model` typed here set a session-scoped dispatch model override, beginning with v2.1.172.
- Subagent and skill autocomplete started following `--plugin-dir` in v2.1.200, when the flag was placed after `agents`. The dispatched sessions received the flag too:

```bash
claude agents --plugin-dir <directory>
```

- Voice dictation was supported from v2.1.145.

**Peek panel reply input** (answers a session without entering it)

- Voice dictation arrived here in the same release, v2.1.145.

**Attached conversation** (`claude attach <id>`)

Version 2.1.198 reassigned the ways out:

| Action | Destination from v2.1.198 |
| --- | --- |
| `←` | Agent view |
| `/exit` | Agent view |
| `Ctrl+Z` | The shell |

Before that release, `←` and `/exit` exited to the shell. Someone who attached from a terminal and wants the prompt back should therefore press `Ctrl+Z`, while someone who wants to look over the other sessions can use either of the first two.

**Signing in**

Also in v2.1.198, `/login` began running within agent view and opening the sign-in dialog.